**Is every extracted field guaranteed a citation when Claude citations are enabled?**

*Since citations are a built-in feature, I assume each field I request comes back filled in and cited. Can I skip validation?*

Keep the validation. When you prompt Claude for one "field: value" line per field with citations enabled, the Claude API promises neither a value nor a citation for each field. What it does guarantee is that returned citations point validly into the documents you provided. After parsing, confirm that every field has a value and at least one citation:

```python
def incomplete(result, expected):
    # result maps field name -> {"value": ..., "citations": [...]}
    return [
        name for name in expected
        if name not in result
        or not result[name]["value"]
        or not result[name]["citations"]
    ]
```

This Python function returns the names of fields that fail either check.